An accountant approves a consent prompt in one browser tab after declining it in another. The app sees its "accept" echoed in a 200 reply and shows a green check, although the earlier decline was the one that counted.

The app answers `agent.mcp_elicitation` events in a Managed Agents session on Amazon Bedrock by posting `user.mcp_elicitation_response` to the beta Send Events endpoint. The service applies only the first answer, yet the response contains a `BetaManagedAgentsBedrockUserMCPElicitationResponseEvent` for every answer, applied or not. Seeing it there proves nothing about the outcome.

The session's event list holds only the applied answer. The app should search that list, not a child thread's, for an event with the same `mcp_elicitation_id`. If none exists, the elicitation is still waiting only when its id is in `stop_reason.event_ids` of the latest status event of a thread that is not `terminated`.